Every student, whether working below, at or above level, finishes with one open-ended or reflective question in ELA (English language arts) materials built under Anthropic's `k12-lesson-differentiation` skill. An example is "What do you think the author's main purpose was? Use evidence from the text." No tier may skip it, and the teacher plan has to list it in that tier's "Worksheet tasks" line, since rule R5 counts any printed task left out of the plan as a failure. The question is stored as `shared.reflect_prompt`.